**Q: My understanding is that Glean can fetch a document by URL, but that going by ID is the more portable choice. Does that hold up?**

It does. `POST /rest/api/v1/getdocuments` fetches full document details, including text content, by document ID. The request needs a `documentSpecs` array, which is required, and each entry takes one of two forms. According to the enterprise-search skill's API reference in anthropics/claude-tag-plugins, `{"id": "..."}` is the preferred form, while `{"url": "..."}` works on real Glean only. If your code might run against a Glean-compatible backend, send the ID:

```json
{"documentSpecs": [{"id": "12345"}], "includeFields": ["DOCUMENT_CONTENT"]}
```